**An export that stops after the first batch**

Hana, a data engineer at a logistics firm, loads session records into a warehouse. Her job captures only the first batch, and she has been trying to decode the token in the response to work out an offset.

`GET /v1/compliance/apps/sessions/local` in the Claude Compliance API paginates with a cursor. Each response includes `next_page`, a string prefixed `page_`, which Hana passes back as the `page` query parameter. When `next_page` is null, there is no further page and the job can stop.

```bash
curl -G https://api.anthropic.com/v1/compliance/apps/sessions/local \
    --data-urlencode "page=$NEXT_PAGE" \
    -H 'anthropic-version: 2026-10-21' \
    -H "Authorization: Bearer $ANTHROPIC_COMPLIANCE_API_KEY"
```

Here `$NEXT_PAGE` holds the previous response's `next_page` value. Pagination runs forward only, and no reverse cursor exists. Hana should drop the decoding, because the token is an opaque string whose format may change without notice.